**Worked example: a link to April 2026 spam transactions on Ethereum in TRES Finance**

A user asks for a dashboard link showing last month's Ethereum SPAM transactions, meaning April 2026. The tres-ledger-link skill in the TRES Finance plugin for Claude Code directs Claude to build a URL for the ledger's Transactions tab, and the steps run as follows.

1. **Dates.** The range becomes `fromDate=2026-04-01&toDate=2026-04-30`. Explicit dates go with `dateType=Custom%20date` or with no `dateType` at all. They are never combined with `Last%2030%20days` or `All%20time`.
2. **Platform.** Platform names are written in lowercase, so the value is `ethereum` and not `ETHEREUM`.
3. **Activity.** Every other enum ID follows the schema's spelling: `SPAM` instead of `Spam`, and `CRYPTO` instead of `crypto`. Display names are not allowed where the dashboard expects enum IDs.
4. **Spam flag.** Because `activities` includes `SPAM`, the skill has Claude add `showSpam=true`, which makes the link self-contained.
5. **Handoff.** The URL goes on a line of its own so it is easy to copy. A brief statement names the encoded filters and the org subdomain (the organization-specific first part of the host name), letting the user sanity-check the link before forwarding it to a customer.

The skill's sample handoff reads:

> Built for org `<subdomain>`: filters are platform=ethereum, activities=SPAM, fromDate/toDate Apr 2026 (Custom date), showSpam=true.

```
https://<subdomain>.tres.finance/ledger?fromDate=2026-04-01&toDate=2026-04-30&dateType=Custom%20date&platforms=ethereum&activities=SPAM&showSpam=true
```